**Q: My repo has both a package.json and a Cargo.toml. The plugin-dev load-context.sh example would record both project types, correct?**

No, it would record only `nodejs`. The script is the example for the Context Loading pattern in "Common Hook Patterns", a Claude Code hook reference in Anthropic's plugin-dev plugin. It first runs `cd "$CLAUDE_PROJECT_DIR" || exit 1`. If package.json exists, it appends `export PROJECT_TYPE=nodejs` to `"$CLAUDE_ENV_FILE"`. The Cargo.toml test is an `elif` branch, so `export PROJECT_TYPE=rust` is appended only when package.json is absent and Cargo.toml is present.

```bash
#!/bin/bash
cd "$CLAUDE_PROJECT_DIR" || exit 1

# Detect project type
if [ -f "package.json" ]; then
  echo "📦 Node.js project detected"
  echo "export PROJECT_TYPE=nodejs" >> "$CLAUDE_ENV_FILE"
elif [ -f "Cargo.toml" ]; then
  echo "🦀 Rust project detected"
  echo "export PROJECT_TYPE=rust" >> "$CLAUDE_ENV_FILE"
fi
```